**How `quote-build` frames pricing**

`quote-build`, the quoting skill in the Claude for Manufacturing plugin, describes pricing a make-to-order job as two activities: building up a cost, and then applying commercial judgment. The skill notes that every job is priced fresh. It gives this as the reason that quoting is "skilled, slow, expert work" and that the estimator is usually the bottleneck.